**Why the changes pane may not open in a background session**

Setting `tui` to `default` does not take a Claude Code background session out of fullscreen; background sessions use that layout regardless. Even so, the pane of uncommitted changes will appear there unasked only for a person who previously kept it open. Anyone else can still bring it up on request, just as in other sessions, by typing `/diff`, the command of the built-in `diff` mod.